# Worked Example: The code-reviewer Agent

The component schemas of the create-cowork-plugin skill, in Anthropic's anthropics/knowledge-work-plugins repository, include a sample agent named `code-reviewer`. A plugin agent is a Markdown file with YAML frontmatter at `agents/agent-name.md`. This is the sample's frontmatter, shortened to one of its two examples:

```markdown
---
name: code-reviewer
description: Use this agent when the user asks for a thorough code review or wants detailed analysis of code quality, security, and best practices.

<example>
Context: User is about to merge a PR
user: "Review this before I merge"
assistant: "Let me run a comprehensive review using the code-reviewer agent."
<commentary>
Pre-merge review benefits from the agent's structured analysis process.
</commentary>
</example>

model: inherit
color: blue
tools: ["Read", "Grep", "Glob"]
---
```

The name passes the naming rules: it falls within 3-50 characters, contains only lowercase letters and a hyphen (numbers are also allowed), and begins and ends with an alphanumeric character. Underscores, spaces and special characters would be disallowed.

Inside the description, the `<example>` block has four parts: a Context line, a user message, an assistant reply, and a `<commentary>` that explains why the agent triggers.

`model: inherit` is one of four permitted values, the others being `sonnet`, `opus` and `haiku`. The color `blue` matches the guideline that blue or cyan marks analysis and review. The remaining choices are green for success-oriented tasks, yellow for caution and validation, red for critical and security work, and magenta for creative and generation work. Of the five fields, only `tools` is optional, and here it limits the agent to Read, Grep and Glob.

After the frontmatter, the Markdown body defines the role ("You are a code review specialist"), lists core responsibilities and an analysis process, and sets an output format that groups findings as Critical, Warning or Info.